**`claude-fable-5-2`: model name change and rate limit check**

`claude-fable-5-2` is the model ID for Claude Fable 5.2 on every platform except Amazon Bedrock, which takes an inference profile ID such as `global.anthropic.claude-fable-5-2`. In Python, the change from Claude Fable 5.1 is:

```python
model = "claude-fable-5-1"  # Before
model = "claude-fable-5-2"  # After
```

Check your rate limits before production traffic moves. Claude Fable 5.1 and Claude Fable 5 share one rate limit, and Claude Fable 5.2 has a separate one of its own.